Chloe's company routes Claude Code through a gateway, a service that sits between her machine and the model provider. During a long refactoring session, a request came back with a 400 error and no explanation. She wants to know what Claude Code does next and whether her session is left in a different state.

Version 2.1.347 (December 14, 2026) changed how Claude Code recovers from unexplained 400 errors behind gateways and on Bedrock, Vertex and Foundry. It retries once, and then it turns off optional API features. Those features stay off until she runs:

```
/clear
```

So Chloe's conversation may be running without optional API features after such an error, and `/clear` is the point at which that state ends. A colleague working on Foundry with no gateway gets the same recovery sequence.